**Q: New here. How does Claude tell a successful shell command from a failed one when all I send back is text?**

There is a field for exactly this. With the Claude API's bash tool (`bash_20250124`), your application runs each command Claude requests and answers with a `tool_result` block. Adding `"is_error": true` to that block marks the tool call as failed, and the block's `content` carries the message that says what occurred. Use the pair both when a command fails and when the bash session itself breaks. A timeout, for instance, is reported with this block inside a `user` message:

```json
{
  "type": "tool_result",
  "tool_use_id": "toolu_01A09q90qw90lq917835lq9",
  "content": "Error: command did not finish within 30 seconds",
  "is_error": true
}
```